**Q: I deployed the commerce-agents merchant agent to Managed Agents and got an agent id back. How do I actually talk to it?**

You create a session, which needs an environment and a vault holding your MCP server's credential. The platform matches the vault entry to the server in the agent's manifest by URL. Post `agent`, `environment_id` and `vault_ids` to the sessions endpoint:

```bash
H=(-H "content-type: application/json" -H "x-api-key: $ANTHROPIC_API_KEY"
   -H "anthropic-version: 2023-06-01" -H "anthropic-beta: managed-agents-2026-04-01")
curl -sS https://api.anthropic.com/v1/sessions "${H[@]}" -d '{"agent": "<AGENT_ID>",
  "environment_id": "<ENVIRONMENT_ID>", "vault_ids": ["<VAULT_ID>"]}'
```

Once the session exists, your portal posts `user.message` events to it and reads the session's event stream.